**The `mcp_oauth_validate` endpoint**

`mcp_oauth_validate` is the final path segment of the Validate an MCP OAuth Credential endpoint in the beta Claude API for vaults. The endpoint is called with `POST`, and it validates a vault credential of the MCP OAuth kind. Its URL carries `{vault_id}` for the vault and `{credential_id}` for the credential being validated.

```
POST /v1/vaults/{vault_id}/credentials/{credential_id}/mcp_oauth_validate
```